`--profile` and `ANTHROPIC_PROFILE` handle unusable profiles differently in the latest version of the Claude Platform `ant` CLI. The following rules apply unless a key or token is piped to the command. With `--profile`, API requests fail if the profile doesn't exist, and also if it is signed out and holds no federation settings. With `ANTHROPIC_PROFILE` naming a profile that doesn't exist, requests fail unless `ANTHROPIC_API_KEY` or `ANTHROPIC_AUTH_TOKEN` is set.